**Q: How does Anthropic's clinical-trial-protocol skill justify the study design and set it against earlier trials?**

Two subsections close the protocol Background in this skill from Anthropic's healthcare plugin.

Subsection D, Rationale for Current Study Intervention, explains biological plausibility and the supporting evidence. It states what is novel: first in indication, a new dose or regimen, or a new population. It also explains the design choice, including randomized controlled trial (RCT) versus single-arm, comparator and duration.

Subsection E, Similar Clinical Trials and Lessons Learned, identifies 3-5 trials from the skill's Step 1 research. Each is given with its NCT number (ClinicalTrials.gov identifier), title, sponsor, design, N and key results. The subsection then sets out the lessons those trials teach and how the current study differs.